**Q: I run a small law practice with several clients. What is the matter-workspace skill in the ai-governance-legal plugin for?**

It keeps each client's or engagement's context apart from every other one. The skill is part of the ai-governance-legal plugin in Anthropic's claude-for-legal GitHub repository, and the unit it manages is called a matter workspace, a separate space for one client or engagement. The intended users are private-practice lawyers who carry many matters at once, whether they work solo, at a small firm or at a large firm. For them, context from one matter must not leak into another. The skill describes itself as the "thin file-management layer" that makes this separation hold, so its job is creating, listing, switching, closing and detaching from workspaces.